Nothing in the JSON below mentions an MCP server, yet it starts a Claude Managed Agents (beta) session for an agent that uses one. The server's name and URL were declared earlier, in the request that created `agent_abc123`, and that request has to come first. What remains is to name the agent and the environment, enable `async_tools` and attach the credentials vault `vlt_abc123`.

```json
{
  "agent": "agent_abc123",
  "environment_id": "env_abc123",
  "async_tools": { "type": "enabled" },
  "vault_ids": ["vlt_abc123"]
}
```

Over raw HTTP, these four fields are the body of `POST https://api.anthropic.com/v1/sessions`, sent with `anthropic-beta: managed-agents-2026-04-01`.